After a recipe app switched its ingredient extractor from Claude Haiku 4.5 to Claude Haiku 5.5 on the Claude API, the usage chart jumped. The prompts were untouched and users were submitting the same kinds of recipes, so the developer began hunting for a bug that duplicated text.

A rise in input tokens is expected here. Claude Haiku 5.5 has a newer tokenizer, which is what divides text into countable tokens, and the same input text produces approximately 30 percent more tokens than on Claude Haiku 4.5. That holds for all models that use this tokenizer, including Claude 4.7 and later models. A recipe prompt that measured 1,000 tokens on Haiku 4.5 would land somewhere near 1,300, with the exact figure depending on the content. The developer can recount the extraction prompts on Claude Haiku 5.5 and reset the chart's baseline to the new numbers.